A game studio is drafting experimental instructions and scripts that have Claude generate quest dialogue. The lead developer wants them kept away from the live game's jobs until they are ready, and she uploads them to the Default Workspace, assuming that teammates assigned to other workspaces can't reach them.

That placement doesn't give her separation. On Claude Platform, the Default Workspace is open to every service account and to every user whose organization role allows API access, on top of whichever workspaces they were added to. Her uploads are custom Agent Skills (folders of instructions, scripts and resources for Claude), and any API key with access to a workspace can read, use and delete all the custom Skills there. She should put the experimental Skills in a workspace of their own and access it only with API keys scoped to that workspace.